How long can each piece of text be when defining an agent in the Claude Managed Agents beta? Instructions get the most room: 100,000 characters in the optional `system` prompt. A summary of the agent fits within 2048 characters in the optional `description`. The agent's label must be between 1 and 256 characters, so it cannot be empty, and it goes in `name`. CreateAgent requires only that `name` and a `model`.